**Scenario Walkthrough: Four Actions in Claude Code's Sandboxed Bash Tool**

Under the permission-based model that Anthropic described on October 8, 2025, Claude Code was read-only by default. It asked before modifying files or running commands, and although static analysis auto-allowed safe commands like `echo` or `cat`, most operations needed explicit approval. The sandboxed bash tool introduced that day lets commands run inside limits set in advance, with fewer prompts. Four cases show how those limits apply.

**A command writes to a file in the current working directory.** The sandbox's filesystem isolation allows both reading and writing there.

**A command tries to modify a file outside that directory.** The modification is blocked. The boundary is configurable, since users can allow or disallow specific file paths.

**A process requests a domain for the first time.** Its only route to the internet is a unix domain socket connected to a proxy server running outside the sandbox. That proxy enforces restrictions on which domains a process can connect to and handles user confirmation for newly requested ones. Users can allow or disallow particular domains, and those wanting more security can customize the proxy to enforce arbitrary rules on outgoing traffic.

**A prompt injection succeeds.** Anthropic claims that sandboxing keeps even a successful injection fully isolated, so that it cannot impact overall user security. By the company's account, a compromised Claude Code is unable to steal the user's SSH keys or to phone home to an attacker's server.